Tomás maintains SDK code and volunteers in a Model Context Protocol (MCP) Working Group across several time zones. Every minor item waits for the next call, so the agenda overflows and he loses evenings to topics that nobody disputes. He wonders whether the group really has to meet over each one.

SEP-2149, the Final Process SEP on MCP group governance created 2025-01-15, addresses this by making lazy consensus the default. Lazy consensus works through an announcement and a deadline. The SEP gives two reasons that match Tomás's complaint: it enables efficient decision-making for routine matters, and it reduces meeting burden.

He can propose that routine items be announced with a deadline instead of queued for a call. The approach has a stated limit, because SEP-2149 reserves voting for contested or high-impact decisions. The SEP records the design as accepted and does not reflect later changes.